Changing a Claude workspace's rate limits doesn't require writing code against the Rate Limits API's Set Workspace Rate Limits endpoint. A point-and-click route exists as well: pick the target workspace in the **Workspace** dropdown menu, find the model, and use the **Edit** control beside it. Both controls are on the Claude Console's Rate limits page.